**The `content_block_location` citation type**

`content_block_location` is the `type` of citation that the Claude API returns for a custom content document, meaning a document supplied as a list of content blocks. Five fields accompany the type. `cited_text` holds the passage, `document_index` and `document_title` identify the document, and `start_block_index` and `end_block_index` give the range of blocks that support the claim.

```json
{
  "type": "content_block_location",
  "cited_text": "The exact text being cited",
  "document_index": 0,
  "document_title": "Document Title",
  "start_block_index": 0,
  "end_block_index": 1
}
```